**When Anthropic's apt repository isn't an option for Claude Desktop**

Some Ubuntu or Debian users can't install the Claude desktop app (beta on Linux) through Anthropic's apt repository. Their fallback is to fetch the package file by hand. A single `curl` command does this: it detects the architecture with `dpkg --print-architecture`, looks up the latest version listed in the repository's `Packages` index, and downloads that Claude Desktop `.deb` into whichever directory the terminal is in.

```bash
curl -fLO "https://downloads.claude.ai/claude-desktop/apt/stable/$(curl -s "https://downloads.claude.ai/claude-desktop/apt/stable/dists/stable/main/binary-$(dpkg --print-architecture)/Packages" | grep '^Filename: pool/main/c/claude-desktop/claude-desktop_' | sort -V | tail -n 1 | cut -d' ' -f2)"
```